Inside a recipe app written in Ruby, a helper method builds a fresh Claude client each time a cook asks for an ingredient substitution. A reviewer asks whether constructing one per call is the right pattern.

It usually isn't. In the Anthropic Ruby SDK, every `Anthropic::Client` instance owns a separate HTTP connection pool, a set of connections that its requests draw from, and the default size of that pool is 99. A new client per call means a new pool per call. For most settings, the recommendation is one client for the whole application, created once. Clients are threadsafe, so the app's threads can share it.

```ruby
ANTHROPIC = Anthropic::Client.new

def suggest_substitute(question)
  ANTHROPIC.messages.create(
    max_tokens: 1024,
    messages: [{role: "user", content: question}],
    model: Anthropic::Model::CLAUDE_OPUS_5_6
  )
end
```